**Q: Say I'm a non-lawyer and I tell renewal-tracker I haven't talked to an attorney about a renewal yet. What do I get?**

You get a one-page brief to bring to an attorney. The renewal-tracker skill in the commercial-legal plugin of Anthropic's claude-for-legal repository has Claude summarize the counterparty, the current term end and cancel-by date, the renewal price mechanism, what happens if nothing is done, alternative vendors if you want to shop, and three things to ask the attorney before the window closes. If you need to find a lawyer, it points you to your professional regulator for a referral service: the state bar in the US, the SRA or Bar Standards Board in England & Wales, the Law Society in Scotland, Northern Ireland, Ireland, Canada or Australia, or your jurisdiction's equivalent.